**Q: Switching live conversations over to Claude Sonnet 5.6. Which models' earlier reasoning can it pick up?**

Claude Sonnet 5.6 carries over reasoning from three groups of models only:

- Claude Sonnet 5.5 or earlier
- Claude Opus 5.5 or earlier
- Claude Haiku 5.5 or earlier

If the conversation began on one of these, its thinking blocks (the blocks holding the earlier model's reasoning) remain usable after the switch. Reasoning from anything outside the list, such as Claude Opus 5.6, does not transfer to Claude Sonnet 5.6. You don't have to filter the history yourself: send all of it, and the Claude API drops the thinking blocks that Claude Sonnet 5.6 can't read, with no charge for them.